`credentials.update`, under `client.beta.organization.claude_tag.bundles` in the Anthropic Python SDK, rotates a `bearer` Claude Tag Bundle credential when you pass a new `auth` object. Send every header that the credential needs. The result has the same `id` as before. Check the credential's hosts and settings first, since they apply to the new secret. The Claude Tag API is in beta for Claude Enterprise organizations only.

```python
import os
import anthropic

client = anthropic.Anthropic()

secret = os.environ["NEW_BILLING_API_KEY"]

credential = client.beta.organization.claude_tag.bundles.credentials.update(
    "apc_01SvpyRQK3nN6eH9uhRA7n1q",
    bundle_id="capp_011CZkZjLP1cWxj5EtMmdgbq",
    auth={
        "type": "bearer",
        "headers": [{"name": "Authorization", "value": f"Bearer {secret}"}],
    },
)

print(credential.id)
```